**Q: Tool B only runs for some of the results from tool A. Good fit for PTC?**

Yes. Programmatic Tool Calling (PTC), the Claude API approach in which Claude writes code that calls tools inside the code execution environment, is a good choice when one tool call depends on the results of previous calls. An example is an expense workflow that checks custom budgets only for employees who exceeded the standard limit. Claude's code can fetch the expenses, work out who went over, and call the budget lookup just for those people, keeping state across the calls instead of returning to the model for each invocation. The tools involved should be safe to execute programmatically and repeatedly without human oversight.